**Q: If an invention gets through the technical checks in ip-legal's invention-intake with no red flags, it's going to be recommended for pursuit, isn't it?**

Not necessarily. The `/ip-legal:invention-intake` skill in Anthropic's claude-for-legal repository also weighs the company's technology areas of interest, meaning the areas where the company files patents and the areas where it does not. Claude is told to take these from the practice profile, the plugin's `CLAUDE.md` file, before reading the disclosure. According to the skill, an invention that falls outside those areas "is often a decline even if the technical screen is clean." The wording is "often," so being outside the areas of interest is a common reason to decline rather than an automatic one.